**Q: New to Claude, and our Java service builds with Maven. What goes in the POM to get the official client library?**

Add the Anthropic Java SDK as a dependency. The group is `com.anthropic`, the artifact is `anthropic-java`, and the version to use is `3.24.0`:

```xml
<dependency>
    <groupId>com.anthropic</groupId>
    <artifactId>anthropic-java</artifactId>
    <version>3.24.0</version>
</dependency>
```

With that in place, your project can import the client types, such as `com.anthropic.client.AnthropicClient` and `com.anthropic.client.okhttp.AnthropicOkHttpClient`, and call the Claude API. If you reach Claude through a cloud platform, that platform's artifact (for example `anthropic-java-bedrock`) goes next to this one at the same version.